`httpx2.BaseTransport`, `httpx2.AsyncBaseTransport` and `httpx2.Proxy` stand in for four re-exports that the `anthropic` Python SDK dropped in 1.x: `anthropic.Transport`, `anthropic.ProxiesTypes`, and, from `anthropic._types`, `AsyncTransport` and `ProxiesDict`. They come from `httpx2`, the maintained fork of `httpx` that now forms the SDK's HTTP layer. For proxies, a plain proxy URL string is an accepted alternative to `httpx2.Proxy`.

```python
import httpx2

class TracingTransport(httpx2.BaseTransport):
    ...
```